**Q: The org-wide connector totals are fine, but my manager wants to see usage per person. Can the API split it up?**

Add `group_by[]` to the Claude API's Get Connector Usage request, `GET /v1/organizations/analytics/connectors`. It breaks usage out per member (`user_id`), per RBAC group (`rbac_group_id`) or per product surface (`product`).

```
GET /v1/organizations/analytics/connectors?date=2026-06-01&group_by[]=user_id
```

Grouped rows carry the requested dimension values as additional fields, and they paginate like ungrouped responses through `next_page`. The parameter accepts at most 100 entries, and an unsupported dimension returns 400. If you choose `rbac_group_id`, the rows can sum above org-level totals, because a user counts in every group they held during each covered UTC day. Access is limited to Claude Enterprise organizations using an API key with the `read:analytics` scope.